# Pattern: lending a file to an open session for one step

**Context.** A Claude Managed Agents session (beta) is already open, and a Go program wants to give the agent one more uploaded file, then take it away again. The file was uploaded earlier with `client.Beta.Files.Upload`, so `file.ID` is at hand. A resource is an item attached to a session, and the Anthropic Go SDK manages resources under `client.Beta.Sessions.Resources`.

**Solution.** Attach the file, keep the returned resource, and schedule the detach with `defer`.

```go
resource, err := client.Beta.Sessions.Resources.Add(ctx, session.ID, anthropic.BetaSessionResourceAddParams{
    BetaManagedAgentsFileResourceParams: anthropic.BetaManagedAgentsFileResourceParams{
        FileID: file.ID,
    },
})
if err != nil {
    panic(err)
}
defer func() {
    if _, err := client.Beta.Sessions.Resources.Delete(ctx, resource.ID, anthropic.BetaSessionResourceDeleteParams{
        SessionID: session.ID,
    }); err != nil {
        panic(err)
    }
}()

listed, err := client.Beta.Sessions.Resources.List(ctx, session.ID, anthropic.BetaSessionResourceListParams{})
if err != nil {
    panic(err)
}
for _, entry := range listed.Data {
    fmt.Println(entry.ID, entry.Type)
}
```

**How it works.** `Add` takes the session ID as a positional argument and nests the file parameters inside `BetaSessionResourceAddParams`. It returns the new resource along with an error. The middle step, `List`, needs only a context, the session ID and an empty params struct, and each entry in `Data` reports a resource's `ID` and `Type`. Printing them lets you see what the session currently holds.

**Pitfalls.** The file ID goes in, but a different identifier comes out: `resource.ID` starts with `sesrsc_`, as in `sesrsc_01ABC...`, and that is the value `Delete` expects. The argument layout also differs between the calls. `Add` and `List` take `session.ID` positionally, whereas `Delete` takes the resource ID there and receives the session through the `SessionID` field.